Claude, used in the Claude app, can take a spreadsheet of program statistics and turn it into presentation-ready charts, infographics and dashboards. It does this by pairing its analysis of patterns in the data with file creation tools, so the output can include trend analyses and impact visualizations as well. Claude Academy's "Visualize program data" use case offers this as an alternative to presenting stakeholders with numbers in static spreadsheets. The resulting visuals communicate program satisfaction and organizational performance at a glance.